**Using `origin.kind` to route results**

`kind`, inside the `origin` field of `SDKResultMessage`, lets a TypeScript Agent SDK app separate results that answer its prompt from follow-up turns the SDK injected. Injected follow-ups carry `kind: "task-notification"`, so check the value before you route or suppress a result. One exception matters: results of scheduled runs that your application declares have `kind: "task-notification"` as well. An app that declares scheduled runs must not suppress on `kind` alone.